A moving company's release script tidies up after itself: whenever new quote-writing instructions for Claude go out, it discards the older set. The developer now wonders what would happen if a release turned out to be bad.

With Agent Skills, directories made of a `SKILL.md` file and any bundled files, the older set is the rollback plan. After a new version of a Skill ships, the previous version should be kept as a fallback. Should the new one fail evaluations in production, the team reverts immediately to the last known-good version.

In practice, the script stops discarding the prior version, and production requests name a specific `version`, so reverting means pinning the earlier one again. Requests that omit `version` run the latest version, which in this case would be the failing one. Keeping the Skill directory in Git adds history and rollback capability for the source files.